**One `tool_use_id`, answered twice, in Python**

Reporting a slow test run in two stages means reusing the identifier of the original call:

```python
tools = [
    {
        "name": "run_tests",
        "description": "Run the test suite of one package. A run takes minutes.",
        "input_schema": {
            "type": "object",
            "properties": {"package": {"type": "string"}},
            "required": ["package"],
        },
    },
    {"type": "wait_20261101", "name": "wait"},
]

first = {"role": "user", "content": [
    {"type": "tool_result", "tool_use_id": "toolu_01",
     "content": "Started job 12. The tests are still running.",
     "status": "running"}]}

later = {"role": "user", "content": [
    {"type": "tool_result", "tool_use_id": "toolu_02",
     "content": "A result arrived."},
    {"type": "tool_result", "tool_use_id": "toolu_01",
     "content": "227 passed, 1 failed: test_login"}]}
```

Between `first` and `later` sits Claude's response with the `wait` call `toolu_02`, whose `input` is `{}`. The outcome omits `status` because it is final. Passed with the full history to `client.messages.create` in the Anthropic Python SDK, for example on `claude-opus-5-6`, these pieces form the Claude API's async tools pattern.